If you prefer to describe a Model Context Protocol (MCP) server to Claude Code in JSON, pre-configured OAuth settings are split in two. Your app's client ID and the callback port belong in the config's `oauth` object, while the client secret is covered by its own flag, `--client-secret`, outside the JSON string. The command that accepts this combination is `claude mcp add-json`:

```bash
claude mcp add-json my-server '{"type":"http","url":"https://mcp.example.com/mcp","oauth":{"clientId":"your-client-id","callbackPort":8080}}' --client-secret
```